A student working through a cloud course has an agent running in a container, but its log messages never reach the AWS console. She has an afternoon and wants concrete checks to run in order.

LEARNINGS.md in Anthropic's archived riv2025-long-horizon-coding-agent-demo repository suggests three diagnostic steps for missing CloudWatch logs. She can open the `Dockerfile` and see whether its `CMD` or `ENTRYPOINT` includes `opentelemetry-instrument`, the wrapper that activates automatic instrumentation of Python logging. Next, she can add this setting to the runtime environment variables and retest:

```
OTEL_LOGS_EXPORTER=otlp
```

Finally, she can check whether it matters that a message is written with `logger.info()` or with `print()`. The distinction is worth testing because OTEL (OpenTelemetry) auto-instrumentation patches Python's `logging` module and does not patch `print`.